**Q: Reading Managed Agents events in a shell loop: how do I print the agent's replies and know when to quit?**

Switch on the event type. This assumes the Anthropic CLI (`ant` 2.14.1 or later), `jq`, and a Claude Managed Agents session ID in `$SID`. The beta stream command below shapes each event into a JSON line that includes `type` and `text`:

```sh
exec {stream}< <(ant beta:sessions:events stream --session-id "$SID" \
  --transform '{type,text:content.#(type=="text").text,err:error.message}' --format jsonl)
# pause, then send the kickoff message here

while IFS= read -r -u "$stream" event; do
  case $(jq -r .type <<<"$event") in
    session.status_idle|session.status_terminated) break ;;
    agent.message) jq -r '.text // empty' <<<"$event" ;;
  esac
done
```

The loop breaks on `session.status_idle` or `session.status_terminated`. For `agent.message` events it prints the text, and `// empty` makes `jq` print nothing when the text is absent.